**Hosting Claude Agent SDK agents**

Hosting is the Claude Agent SDK topic that covers deploying an agent. An agent written with the Python package `claude-agent-sdk` or the TypeScript package `@anthropic-ai/claude-agent-sdk` can be deployed to Docker, to the cloud and to CI/CD. It is a follow-on step once a first agent, such as a script that finds and fixes bugs in a file, runs correctly from your terminal.